**`this endpoint is not supported for this organization type`**

`this endpoint is not supported for this organization type` is the message that the Plugins API returns, with status `400`, to an organization that is not a Claude Enterprise organization. A different problem produces a different status. When the API is not enabled for the organization, its endpoints answer `404` and read as nonexistent. A missing resource also returns `404`, so that status alone does not separate the two causes.